Definely's MCP server, according to its Claude marketplace listing, performs four kinds of work on a contract. It can resolve definitions, validate cross-references, map dependencies and run structural diffs. The listing ties these operations to one outcome: seeing "how edits propagate across an agreement", meaning how a change made in one place carries through to other parts of the same contract.